**From denial to decision in an OpenShell sandbox: a sequence**

This sequence follows NVIDIA OpenShell's v0.1.2 policy advisor guide for a connection that the sandbox blocks and cannot describe at the application layer (L7).

**The denial is logged.** Sandbox activity goes to the read-only shorthand log `/var/log/openshell.YYYY-MM-DD.log`, which is the file behind the `/v1/denials` endpoint. A second read-only file, `/var/log/openshell-ocsf.YYYY-MM-DD.log`, holds full OCSF JSON events suited to SIEM ingestion. It is written only if `ocsf_json_enabled` is on, and `/v1/denials` never reads it.

**The sandbox drafts a broad proposal.** A binary may be connecting to a host that the proxy hasn't seen at the application layer. Unable to scope the denial to L7, the sandbox auto-drafts a broad L4 proposal, called a mechanistic draft, so that the operator has something concrete to look at. The agent sees it alongside other pending proposals.

**The agent refines it.** An agent that can do better submits an L7 proposal for the same `(host, port, binary)`. A REST-inspected endpoint states `host`, `port`, `protocol: "rest"`, `enforcement: "enforce"` and a `rules` list of `allow` entries, each with a `method` and a `path`. The guide's sample rule limits `/usr/bin/gh` to PUT on `/repos/NVIDIA/OpenShell/contents/**` at `api.github.com:443`.

**The draft is rejected.** The new submission wins by structural overlap, and the gateway rejects the mechanistic draft with the reason "superseded by chunk X". No cleanup or `supersedes_chunk_id` is needed.

**The refined rule is decided.** Under `auto` approval mode, a proposal with none of the gateway prover's four findings approves automatically. Examples are CDN content fetches, schema URLs and public API discovery on hosts with no credential in scope. A credentialed mutation is meant to escalate and waits for review.